The `artifact_type_` settings in Anthropic's Compliance API give one Boolean per built-in Claude artifact type, each telling whether members can create artifacts of that type. They are `artifact_type_dashboards_enabled` (the Data type, such as dashboards), `artifact_type_design_enabled`, `artifact_type_docs_enabled`, `artifact_type_motion_enabled`, `artifact_type_sheets_enabled`, `artifact_type_slides_enabled` and `artifact_type_whiteboard_enabled`. They come from `GET /v1/compliance/organizations/{organization_id}/settings`. The Design flag covers the built-in Design artifact type, while standalone Claude Design is reported by `claude_design_enabled`.